**The SWA discovery document came back fine. What am I supposed to look at in it before federating to Claude?**

First make sure that you fetched it the way the test requires: from outside your network, with no credentials, using your own `oidc_discovery_url`.

```bash
curl -sS "https://acme.secretsmgr.cyberark.cloud/api/swa/trust-domains/prod.example.com/.well-known/openid-configuration"
```

Then check two things. The `issuer` value must equal your Idira Secure Workload Access (SWA) issuer URL exactly; nearly the same doesn't pass. Next, request the URL in `jwks_uri` and verify that `keys` has entries. Together these confirm that Anthropic can fetch your trust domain's public keys for Workload Identity Federation. A failure of either request means dealing with issuer reachability.